Jonas built a dashboard that flags agent notebooks as "stale" when their last-changed date is old. It keeps flagging one that his newsroom's agent writes to every day.

The dashboard is reading `updated_at` on a Claude API memory store (beta), a named container for agent memories. That RFC 3339 timestamp records when the store itself was last changed. It moves when someone changes the store's `name`, `description` or `metadata`, and it also moves when the store is archived. Changes to the memories inside the store leave it alone.

A store that the agent writes to daily can therefore show an old `updated_at`, while one that was only renamed or archived shows a recent one. Jonas relabels the column "store settings last changed" and stops using it to judge memory activity.